**Reference sheet: the six tools of the Blackbaud plugin for Claude**

Blackbaud's plugin in the Claude marketplace comes with six tools. Their exact names are:

```
get_constituent_details
search_for_constituent_by_name
search_for_event_by_name
get_event_details
get_gift_details
generate_content
```

Sorting the names by their opening word gives three groups. Two begin with `search_for` and end in `by_name`: `search_for_constituent_by_name` and `search_for_event_by_name`. Three begin with `get` and end in `details`: `get_constituent_details`, `get_event_details` and `get_gift_details`. The remaining tool, `generate_content`, follows neither pattern.

Sorting by subject gives another view. Constituents appear in two tool names, one for searching and one for details, and events likewise appear in two. Gifts appear in a single name, `get_gift_details`. No tool among the six is named for searching gifts by name.

These subjects line up with what the marketplace listing claims for the Blackbaud MCP server, the component that brings a user's nonprofit data into Claude's AI workspace. According to the listing, the server securely surfaces constituent details, event records and donation insights, and the user writes no code to get them.

All six tools belong to a plugin that claude.com presents for searching, exploring and querying Blackbaud data. The listing adds a further verb in its longer description, saying that users can also combine Blackbaud data directly from Claude.